**Changing one piece of text in an existing file**

A targeted fix, such as renaming a value on one line, needs three pieces of information: the file, the current text, and its replacement. Claude supplies them as `path`, `old_str`, and `new_str` in the `input` of its tool call, and the application performs the substitution. The Claude Messages API identifies this operation by a `command` value of `str_replace`, the precise-edit command of the text editor tool `str_replace_based_edit_tool`. The following `input` raises a limit from 100 to 200:

```json
{
  "command": "str_replace",
  "path": "primes.py",
  "old_str": "limit = 100",
  "new_str": "limit = 200"
}
```